A Claude Cowork user on a paid plan who cannot see Fable models should check that Claude Desktop is on its latest version, which Cowork requires for them. In the chat apps the step is a selection. On the web, on desktop, or on mobile, the user picks "Fable 5.2," "Fable 5.1," or "Fable 5" from Claude's model picker.